While writing tests for a ski resort's guest chat, a developer mocked Claude's reply as one block of text. The first live question that triggered an internet lookup broke the chat window's layout.

A streamed Messages API response that uses the web search tool holds several content blocks, each numbered by `index`. Anthropic's example on `claude-opus-5-6`, a question about New York City weather, runs in this order:

- Index 0 is a `text` block with a short introduction.
- Index 1 is the `server_tool_use` block, the search call.
- Index 2 is the `web_search_tool_result` block with the findings.
- Index 3 is a `text` block where the answer begins, and the final block is index 17.

All of it travels in a single stream that finishes with `stop_reason` `"end_turn"`. Those numbers describe one example, so the chat window and its mocks should branch on each block's `type` and keep reading until `message_stop`.